**Thinking does not add facts**

Thinking on Claude Platform lets Claude reason before answering, but it doesn't add facts. A supported model such as Claude Opus 5.6 still works from three things: your prompt, tool results, and its training. What thinking contributes is space to test approaches and check results against that material before the answer is written.